**Adding a site to a web tool and getting a 400**

A developer updates a Claude Managed Agents session (beta header `managed-agents-2026-04-01`) so that the enabled `web_search` tool may also use `arxiv.org`, and the update is rejected with a 400 error. The session runs in a cloud environment with `limited` networking, and that environment's host list does not cover the site. Creating a new session with the same mismatch would be refused too. Dropping `arxiv.org` from the tool's `allowed_domains` clears the error, and so does adding the host to the environment's list, `allowed_hosts`.